An open-source maintainer likes the answers her Slack agent gives but wishes it could do things in Slack or GitHub itself instead of only writing back.

The Slack × Claude Managed Agents quickstart (anthropics/claude-quickstarts) lists MCP tools as the extension for this, with Slack or GitHub MCP as examples, so that the agent can act and not only reply. Three pieces are involved:

1. Add `mcp_servers` and `mcp_toolset` to `agents/slack-assistant.md`, the agent's definition file.
2. Add a `vaults/<name>.yaml` file for the credential. `ant apply` manages vault files from ant 1.34.
3. Set `vault_ids` on the session.

Applying the `vaults` directory creates the vault and records its ID in `claude-lock.json`. The session-side edit goes in `src/agent.ts`, and exact shapes come from the `/claude-api` skill's `shared/managed-agents-*.md` docs.